"Model-keyed" describes how the text editor tool is versioned on the Claude API: the version to use follows from the model you target. `text_editor_20250728` serves Claude 4 and later models, and `text_editor_20250124` serves earlier models. The text editor is a client tool, so Anthropic defines its schema and your application carries out the calls.